An embedded-systems team stores years of firmware history in one very large repository. Whenever a developer launches a Claude Code session against it from their branch office, the download runs for half an hour and the session never opens.

They have hit a time limit in Claude Code self-hosted environments, a public beta on Team and Enterprise plans where runners inside your network execute cloud sessions. If a clone or fetch takes over 30 minutes, the session fails to start.

A pre-warmed checkout skips the cold clone. The team's operator supplies a clone at `<base-dir>/<repo-owner>/<repo>`, where a runner with no `checkout` hook keeps its own, for example by building it into the runner image. The limit covers fetches as well, so the clone should be built without `--depth`. With a full clone, each session downloads only the commits that the clone lacks.